While preparing a lecture on data integration, a computational biology instructor wants a clear way to tell students which differences between cells should be kept and which come from how the data were made. She is using sysVI (System Variational Inference), an extension of scVI, as her example.

The scvi-tools skill in Anthropic's bio-research plugin describes sysVI as separating variation into two kinds. Biological variation covers cell type, state and trajectory. System variation covers technology, study and lab effects. With that split, the instructor can sort her examples: two cell types that differ, or cells at different points along a trajectory, show biological variation, whereas a gap between 10x and Smart-seq2 data, or between two labs, shows system variation. The skill's sysVI reference lists the need to separate "system" effects from biological variation as one of the situations for which sysVI extends scVI.